**Q: What kinds of applications is the Zoom Video SDK for Linux built for?**

A: The video-sdk/linux skill in the partner-built Zoom plugin for Claude (anthropics/knowledge-work-plugins on GitHub) describes it as a C++ library optimized for eight uses. Headless bots come first, with Docker and WSL support and no display required. Raw data access captures YUV420 video and PCM audio, and raw data injection sends custom media through a virtual camera or mic. Screen-share data can be captured or injected. Cloud recording saves sessions to Zoom cloud, live streaming sends them to RTMP endpoints, and live transcription provides real-time speech-to-text. The eighth item is Qt/GTK integration for UI framework support.